A growth marketer has built a working demo in her spare hours, but only product managers seem to have a route for getting company resources behind an idea. Clay's solution is a scheduled review. According to "The Claude Code guide for startups" (August 20, 2026), Clay holds quarterly reviews where prototypes are considered and can enter the formal roadmap. The guide notes that the road to prioritization is clear for product managers but less clear for non-technical employees.

The guide credits this process for an autonomous agent built by a member of Clay's go-to-market team. The agent visits websites, fills out their lead-capture forms, times how long the response takes, rates the experience and generates a performance report. The marketer could propose the same kind of recurring review, so that demos like hers get a hearing every quarter.